**Q: In a trade study, if one design blows the size limit, does it just get a bad score on that criterion?**

No. The trade-study-report skill in Anthropic's Claude for Manufacturing plugin treats an option that violates a hard requirement as "disqualified, not low-scoring." A hard requirement is a condition that a design must meet to be considered at all. The skill's examples of violations are exceeding the envelope, missing a mandatory certification and failing a pass/fail load case. A design that does any of these is taken out of the scored ranking rather than penalized within it. The skill's sample wording excludes an Option D because it exceeds a 400mm envelope constraint at 412mm, and calls that "disqualifying, not a scoring penalty."